Every handler in a greeting-card writer's TypeScript codebase repeats the same two checks: is this event an incremental content update, and is the update text? The developer wants only the new words of the verse as Claude produces them, and the repeated conditions clutter each file.

The Claude API's TypeScript SDK offers a shortcut on the stream object. `stream.on("text", ...)` calls its listener with just the delta string, meaning the newly arrived piece of text. That is simpler than filtering `content_block_delta` events manually, testing for `text_delta`, and reaching into `event.delta.text`.

```typescript
const stream = client.messages.stream({
  model: "claude-opus-5-6",
  max_tokens: 64000,
  messages: [{ role: "user", content: "Write a retirement card verse" }],
});

stream.on("text", (text) => {
  process.stdout.write(text);
});

const finalMessage = await stream.finalMessage();
```

To wait for the end, the code awaits `finalMessage()`, which returns the complete `Anthropic.Message`. It does not wrap the `.on()` listener in `new Promise()`.